A history teacher is building a homework helper on the Claude Messages API. He wants it to read pages from one archive site only, to fetch at most three times per request, and to have citations turned on.

`WebFetchTool20250910`, with `type: "web_fetch_20250910"` and `name: "web_fetch"`, has options for each wish. `allowed_domains` lists domains to allow fetching from, and `blocked_domains` lists domains to block. `max_uses`, minimum 1, is the maximum number of times the tool can be used in the API request. Citations for fetched documents are disabled by default, so he enables them in `citations`.

```json
{
  "type": "web_fetch_20250910",
  "name": "web_fetch",
  "allowed_domains": ["example.org"],
  "max_uses": 3,
  "citations": {"enabled": true}
}
```

A further option, `url_sources`, sets which sources contribute to the set of URLs the tool may fetch. He omits it, which means every source.